Priya maintains a small Python library for reading weather station data, and she has started letting an AI agent review incoming changes. Her worry is that the agent writes up its first pass and stops there. She wants wording that asks for one more look.

The pull request review crew in Anthropic's GitHub repository anthropics/claude-quickstarts has a prompt for this. The crew is a group of Claude agents that reviews each pull request that is ready for review, and it lives in the `pr-review-crew` folder. Its file `prompts/again.md` opens with this instruction to the agent doing the review:

```
Go back over your review once more before you finish.
```

The rest of the file says what the extra pass covers: a second fault where one was found, promises that the change removed, and anything not yet run. Priya can read `pr-review-crew/prompts/again.md` and model her own wording on it.